`voyage-context-4` and its predecessor `voyage-context-3` list a context length of 120,000 tokens, but that figure holds only when you set `enable_auto_chunking` to `true`. In any other case, the total number of tokens across all inputs can't exceed 32,000. Both are contextualized chunk embedding models from Voyage AI by MongoDB, called with `contextualized_embed()`, and they produce chunk-level vectors that capture the context of the full document.